**The "dc_" tools of the Intapp Celeste connector**

The Intapp Celeste connector for Claude, listed on the Claude Marketplace, provides 17 tools in total. Ten of them share the name prefix `dc_`, and they appear first in the listing's tool list, in this order:

```
dc_list_objects
dc_list_fields
dc_find_records
dc_entry
dc_lookup
dc_aggregate
dc_check_duplicates
dc_create_record
dc_update_record
dc_query
```

The remaining seven tools in the connector have names without that prefix.